The Zoom plugin's general skill runbook, in Anthropic's knowledge-work-plugins repository, lists three maintenance practices under "Confirm Cleanup + Upgrade Posture". Stale route links should be removed whenever skills are renamed or moved. References to `.env` keys should be kept centralized in environment variable reference docs. Compatibility notes should be refreshed after each major SDK/API update cycle.